Your most recent certificate authority (CA) isn't necessarily the one that an MCP tunnel install in Claude Enterprise depends on. When the install serves your own server certificate, what counts is which CA signed the `tls.crt` that is actually deployed there. On release 3.0.0 or later, take that signing CA's `ca.crt` and print its fingerprint from the folder containing it:

```bash
openssl x509 -in ca.crt -noout -fingerprint -sha256 | cut -d= -f2 | tr -d : | tr A-F a-f
```